**Q: I thought the sandbox that analyzes files in Chat was cut off from the network. Can it install packages now?**

It can, if hosts are listed. For third-party (3P) deployments, Claude Desktop v2.42304.0 (2026-10-15) changed Chat's file-analysis sandbox, the `chatAdvancedFileAnalysisEnabled` feature, to reach the hosts in `coworkEgressAllowedHosts`, for example to install packages. Before that release it had no network access by default, which is what you remember. With no list, or with an empty one, it still has none. Admins should note that, as in Cowork, the sandbox's commands run without an approval prompt, so it can contact any listed host without a user confirming.